**Q: What happens to a shell command in Manual mode when the provider's review returns no answer either way? Can I make Claude stop and ask?**

Your `builtinToolPolicy` configuration key decides. In Claude Desktop on 3P 19.39161.1 or later, a Claude tab session in **Manual** mode asks the inference provider to review Claude's shell commands. When a command gets no verdict, it runs by default. Claude can still refuse it if the request's content prevented the review, for example because the request was too long.

To get a prompt, set `Bash` to `"ask"` in `builtinToolPolicy`, and Claude asks the user first. Flagged commands are a different case: they don't run, and Claude doesn't ask. The main conversation on Claude 3 models, Claude Opus 4 and 4.1, and Claude Sonnet 4 and 4.5 doesn't request the review.